An older installation of the Anthropic PHP SDK can be the reason a Claude Managed Agents example fails after being pasted in as published. Anthropic's examples are written for SDK 1.0.0 or newer, where calls such as `BetaManagedAgentsAutoPolicy::with()` and `BetaManagedAgentsAgentParams::with(id: $agent->id, version: $agent->version)` are complete as shown. Releases before 1.0.0 expect something more on most `::with()` calls: a `type:` argument. Moving the `anthropic-ai/sdk` package to 1.0.0 or later meets the version requirement of the examples.